Midway through an afternoon of edits, a freelance web developer named Jonas feels that Claude Code is checking with him at the wrong moments for the work at hand. He assumes he has to quit the terminal session and start again to change that. The setting he is looking for is the permission mode, which controls the actions Claude may carry out in a session without asking the user beforehand. No restart is needed: pressing `Shift+Tab` at any time switches the permission mode of the session he is in. The shortcut cycles through the modes, so Jonas can press it again to move on to the next one, and he can change modes later in the same session when the task changes.